Modal jobs started from the standalone Claude Science app are not stopped when access to the app ends (December 16, 2026, or January 8, 2027 for Enterprise). They keep running, and they keep billing. Their results are at risk: output from such a job can be lost unless Claude wrote it to a Modal Volume.